A planner is taking on a client who has long-held investments, some private funds, a trust and a retirement goal. She wants to know what moving the holdings would mean for taxes and how the rest fits together.

Several connectors listed for Anthropic's Claude for Financial Advisors plugin apply. 55ip, from J.P. Morgan Asset Management, lets advisors evaluate the tax impact of moving a client's holdings into a new portfolio. MoneyGuide brings the household's plan: net worth, probability of success and goals. Conquest Planning brings its Strategic Advice Manager planning engine for creating and updating plans. Wealth.com gives a structured view of the estate plan, including trust and will summaries, and the full balance sheet. For the private funds, iCapital brings alternatives holdings and performance, while CAIS lets advisors query fund data and review manager and fund performance.